**Q: When I install something from `claude-community` in Claude Code, do I just get whatever commit the author pushed most recently?**

For nearly every entry, no. The `claude-community` marketplace catalog pins almost all of its plugins to a commit SHA, the identifier of one specific commit. Where a plugin is pinned this way, Claude Code refuses to install a different commit. The protection holds only for entries that are pinned, and "nearly every entry" isn't all of them. A pin also fixes only which commit you receive, not what the code in it does, so you should still review a `claude-community` plugin before installing it.